A plan that describes a table, type or message writes it in the language the project already uses for it, whether `sql`, `ts`, `proto`, `json`, `py`, `graphql` or another, and must declare that language in `lang`. Projects without types still have an option: under `lang="js"`, a JSDoc typedef or an object literal commented key by key states the shape. Giving the block an `id` keeps reader edits across a page reload, while `title` supplies its name. The block is `doc-schema`, part of the html-plan plugin in Anthropic's claude-plugins-community repository, and its opening tag looks like this:

```html
<doc-schema id="table" lang="sql" diff title="scheduled_messages" caption="Green is proposed. Red goes away.">
```